Certain elements stay the same in every generative art viewer built with this Claude skill. The header, sidebar and main canvas area keep their arrangement, and the UI colors, fonts and gradients keep Anthropic's branding. In the sidebar, the Actions section is reproduced as is, along with the Seed section's display, Previous/Next buttons, Random button, and jump input with its Go button. These are the parts of `templates/viewer.html` that the algorithmic-art skill, in the anthropics/skills GitHub repository, marks as FIXED and to be included exactly as shown.